**Q: Which workloads actually benefit from Claude's prompt caching?**

Prompt caching on the Claude API reuses a prompt prefix (the leading part of a request) that was processed recently, and four kinds of workload get particular value from it:

- Prompts that carry many examples.
- Prompts loaded with large amounts of context or background information.
- Repetitive tasks that run under consistent instructions.
- Long multi-turn conversations.

In each case, successive requests can open with the same material. A classifier that sends the same instructions and worked examples before each new input is a typical fit, and so is a chat whose earlier turns are sent again with each new message.